An IT administrator at a design agency gets a message from a copywriter: "I made an add-on for Claude and want to pass it to my editor. Can you allow that?" The administrator needs to know which setting controls it.

The answer is the organization's skill sharing setting. In Claude, sharing plugins with specific people follows that setting, so turning skill sharing on also turns on plugin sharing with people.

The administrator should know the effect before making the change: one setting covers both kinds of sharing, so staff gain the ability to share skills and to share plugins with specific colleagues. With skill sharing on, and with the agency on a Team or Enterprise plan, the copywriter can share a plugin that she uploaded or created with her editor in Claude apps.